**`usageTags` and per-session header values in Claude Desktop on 3P**

A tag in `usageTags` can give an individual chat, task, or Code session its own header value in Claude Desktop on 3P (third-party mode). The two keys that add headers to every model request cannot do this. `inferenceCustomHeaders` holds extra routing and tenant headers as plain configuration, and the script in `inferenceCredentialHelper` can print headers alongside the credential, but neither one can vary a header value by chat, task, or Code session.